**Which dosing blocks address pregnant or breastfeeding users**

A pregnant or breastfeeding person may ask a Claude-based application about taking an over-the-counter medicine themselves, which is a separate case from dosing a child. Instructions on mentioning the relevant warnings appear in the system prompt text that Anthropic provides for Claude Opus 5.6 and for Claude Sonnet 5.6. No such instructions are in the Claude Fable 5.2 text, which deals only with children's doses. Each of these texts is a version of the medication dosing block, wrapped in `<medical_guidance>` tags.